While building a wine label scanner on `claude-opus-5-6`, a developer has to decide whether the question or the bottle photo goes first in the message. For Claude vision, the recommended arrangement is image first, text second, whenever the use case permits it, because Claude works best that way. The advice parallels putting long documents ahead of the query in a text prompt. The Python `content` list for the Messages API request would be:

```python
content = [
    {"type": "image", "source": {"type": "base64",
                                 "media_type": "image/jpeg",
                                 "data": label_data}},
    {"type": "text", "text": "What region and vintage does this label show?"},
]
```

Here `label_data` is the base64-encoded photo. The ordering is a preference and not a requirement. An image placed after the text, or between two pieces of text, still performs well, so a screen whose flow demands another order can keep it.